**The step that is easy to miss in hand-built Java tracing of Claude calls**

Setting only a tracer provider on the OpenTelemetry builder leaves a gap. Nothing registers a propagator, the component that carries trace context in request headers, when OpenTelemetry for Java is constructed in code. Anyone tracing Claude API calls through the Anthropic Java SDK therefore adds one call to the `OpenTelemetrySdk.builder()` chain, and that call supplies the W3C trace context propagator:

```java
.setPropagators(ContextPropagators.create(W3CTraceContextPropagator.getInstance()))
```

In the full chain it sits between `.setTracerProvider(tracerProvider)` and `.buildAndRegisterGlobal()`.